**Typing Skills after the 0.122.0 renames in the Anthropic TypeScript SDK**

Three response types for creating, retrieving and listing Skills in the beta namespace (`SkillCreateResponse`, `SkillRetrieveResponse` and `SkillListResponse`) gave way to one name on 2026-08-27, when Anthropic TypeScript SDK 0.122.0 shipped. The Skill object from `client.beta.skills.create()`, `retrieve()` and `list()` became `BetaSkill`. That name had previously described something else, the `{type, skill_id, version}` item held in `BetaContainer.skills` in beta Messages. Request code using `BetaSkillParams` needed no rename, but code that typed those container items had to move to `BetaContainerSkill`.